**Is there a grace period after revoking a certificate authority on an MCP tunnel in Claude Enterprise? I figured installs would keep working until their next restart.**

No, there is no grace period. The moment an Owner (an Owner or Primary Owner) revokes a certificate authority (CA), requests fail on every install that still uses it. The failures last until an Owner adds that CA again or you replace it.

Because the effect is immediate, revoke a CA only after you have found that no install of the tunnel uses it, and only when a documented step or fix sends you to revoke one. For a research preview tunnel (its page shows a **Beta** badge or **Beta token**, or has no **Connect tokens** section), the revocation procedure applies only on release 3.0.0 or later.